`RGBToYUV420`, a function in the Zoom plugin's Windows Send Raw Video example (anthropics/knowledge-work-plugins), converts red, green and blue values into the Y, U and V values of a YUV420 frame. Its conversion follows BT.601 in integer arithmetic. Each formula takes a weighted sum of `R`, `G` and `B`, adds 128, shifts right by 8 bits, and then adds an offset of 16 for Y or 128 for U and V.

```cpp
int Y = ((66 * R + 129 * G + 25 * B + 128) >> 8) + 16;
int U = ((-38 * R - 74 * G + 112 * B + 128) >> 8) + 128;
int V = ((112 * R - 94 * G - 18 * B + 128) >> 8) + 128;
```